**Is a storage bucket on the to-do list?**

That depends on what the Claude Platform company intends to use once the Claude Console's **Programs** page shows **Configure**. Those turning on Enterprise Frontier Safeguards (beta) move on to adding cloud resources. Others accept the same terms without using that feature, and they can leave a bucket of their own out of the plan. This is the case for companies that use only Enterprise Data Controls.